**What exactly should I send to get the agent to print its workflow?**

*I use the Python SDK with Claude Managed Agents and I know I have to ask the agent for its dynamic workflow. I'm nervous that a sloppy prompt will launch the whole job again. Is there wording for this?*

There is. Wait until the work is done, with every workflow run ended, then send this `user.message` to the same session (Managed Agents is in beta, hence `client.beta`):

```python
client.beta.sessions.events.send(
    session.id,
    events=[{
        "type": "user.message",
        "content": [{
            "type": "text",
            "text": "Print the workflow that you started the run with, word for word, in one code block. Do not start another run.",
        }],
    }],
)
```

The last sentence of the message addresses your worry. Don't send it while a run is open, and expect a paid turn.